MailerLite's plugin for Claude provides eight subscriber tools and one import tool. The subscriber tools are:

- `add_subscriber`
- `get_subscriber`
- `update_subscriber`
- `list_subscribers`
- `get_subscriber_activity`
- `get_subscriber_count`
- `delete_subscriber`
- `forget_subscriber`

The import tool is `get_single_import`. Deleting and forgetting a subscriber appear as two separate tools in the plugin's Claude marketplace listing.